**The "Custom" role type and CVP in Claude Enterprise**

"Custom" is the only role type that receives Cyber Verification Program (CVP) access in Claude Enterprise. While giving access to a tier, the Owner or Primary Owner may see a step called **Choose who changes to Custom**. There they select the people who should get access. The change has a side effect: people on "Custom" have only what their custom roles give them.